The customer experience lead at a shoe retailer has two questions this month. One concerns what shoppers place in their baskets, and the other concerns the pairs that come back. Her store uses Commerce Layer, and she wants to know whether both histories can be reached from Claude.

Both are covered by the Commerce Layer Metrics MCP server, a Claude marketplace plugin whose tools interact with the Commerce Layer Metrics API. For basket data, it offers four cart tools:

```
carts-breakdown
carts-date-breakdown
carts-search
carts-stats
```

For items sent back, it has four return tools:

```
returns-breakdown
returns-date-breakdown
returns-search
returns-stats
```

The two groups mirror each other, with a breakdown, date-breakdown, search and stats tool in each. She gets both sets by selecting "Add to Claude" on the Commerce Layer Metrics listing.